`calendar:read` and `calendar:read:admin`, Zoom classic OAuth scopes described as "View calendar", each have 12 associated APIs in the Zoom plugin's reference in Anthropic's knowledge-work-plugins repository. They get a calendar, get or list calendars in the user's own calendarList, get and list events, list all instances of a recurring event, and query freebusy (availability) information for a set of calendars. They also get and list ACL (access control list) rules, get and list the authenticated user's calendar settings, and get the color definitions for calendars and events.